Users of a manuscript-feedback tool paste an entire chapter as their opening message, so the token threshold is crossed on turn one. The code then reserves the last two turns and finds nothing left over to summarize.

A second condition in the trigger prevents this. Keep-tail compaction on the Claude API (beta header `compact-2026-09-04`) summarizes older turns and keeps recent ones word for word, and a Python loop on `claude-opus-5-6` gates it like this:

```python
if conversation_tokens > COMPACT_AT_TOKENS and KEEP_TURNS < turn < len(QUESTIONS):
    split = -2 * KEEP_TURNS
    older, recent = history[:split], history[split:]
```

`conversation_tokens` is the current size, `COMPACT_AT_TOKENS` the threshold, `turn` the turn number counted from 1, and `QUESTIONS` the scripted list of user messages. Because `KEEP_TURNS < turn` demands more turns than are being kept, `older` always has something in it. With `KEEP_TURNS = 2`, the earliest compaction comes after turn three.